**Structured outputs with async tools**

Structured outputs work with async tools in the Claude Messages API, with one caution. A turn can end while an async tool call is still running, so a JSON response isn't always the final answer. There are two ways to handle this. Give your schema a field that says whether the work has finished, or check your own running calls before you treat the response as final.